Claude Science supports the drafting and editing of manuscripts, with live rendering of LaTeX and Markdown. It also produces progress reports and briefings for a PI (principal investigator), synthesizing them from session history and lab notes. Anthropic's Claude Science product guide lists these writing tasks in the "Polish and publish" stage of the research lifecycle.